Two machines run the same Python agent on the same model, yet only one reports checklist updates. Lena, the platform administrator, compares their settings and finds that one uses a separately installed copy of Claude Code.

That difference can explain the mismatch. The Claude Agent SDK applies its defaults for the task-tracking tools (`TodoWrite`, `TaskCreate`, `TaskGet`, `TaskUpdate`, `TaskList`) through the Claude Code binary that it bundles. From Claude Code v2.1.268, only Claude Opus 4.7, Claude Sonnet 4.6, Claude Haiku 4.5 and earlier models get the tools by default. On other models, no `tool_use` blocks for them appear in the message stream unless the session is opted in.

Pointing `cli_path` (Python) or `pathToClaudeCodeExecutable` (TypeScript) at your own install gives whichever tools that install provides, under its own defaults. Lena checks which tools are available in each running session to see the exact set.